**Which thinking removals do damage?**

*I know the Claude API lets me drop old thinking. So can I prune any block I like, and restore it later if it turns out useful?*

Neither is safe. Preserved thinking allows removal from the start, from the end, or of everything, with the kept `thinking` blocks forming an unbroken run of the original sequence. Two operations break things:

- Removing a block from the middle invalidates every thinking block after it. With A, B, C and D, cutting B invalidates C and D.
- Putting a removed block back invalidates the blocks produced while it was gone. If A was absent when E was generated, restoring A invalidates E.

Prune from an edge, and treat each removal as permanent.